A delivery driver had Claude make two things for her iPhone: a stop checklist and a mileage tally. To swap them, she removes one from the Home Screen and adds the other, and she wishes the checklist could appear in her car too.

Custom widgets in Claude for iOS, in beta on the Pro, Max, and Ultra plans, don't need to be removed for a swap. To show a different one in the same spot, she touches and holds the widget, taps "Edit Widget," and chooses another. To change its size, she touches and holds the widget, then taps a size. The extra large size needs an iPhone with iOS 27.

For the car, size decides the matter. A small widget can also show in CarPlay, in StandBy, and on an iPad Lock Screen.